**`build_options()` and `_build_options()`**

Two Python functions in Anthropic's agent-sdk-workshop repository follow the same pattern:

| Part of the workshop | File | Function |
|---|---|---|
| Guided demo | `01-guided-demo/agent.py` | `build_options()` |
| Breakouts | `02-breakouts/_shared/agent_base.py` | `_build_options()` |

Each one produces the SDK options for an agent, and both end up building the same `ClaudeAgentOptions` shape. The `00-warmup` breakout suggests opening the two files side by side to see the match before moving on to the main breakouts.